**Granting Claude Tag access to everyone, one workspace, or one channel**

Administrators of Claude Tag, which is Claude working in Slack channels, can choose how far a grant reaches: every channel in the organization, all activity in one paired Slack workspace, or a single channel. These three levels are called scopes, and the broadest of them is the Slack page. What gets attached to a scope is a named package that can hold connections, repository grants, domains, plugins, and instructions. That package is called an access bundle.